The Claude Fable family has three versions listed for the browser use tool on Amazon Bedrock (bedrock-runtime) and on Claude Platform on AWS: Claude Fable 5.2, Claude Fable 5.1, and Claude Fable 5. The tool lets Claude read and interact with webpages in an application-run browser through the Messages API. Microsoft Foundry (hosted on Azure) offers the tool too, but its model list contains no Fable version.